**Will my organization keep moving up Claude API tiers on its own?**

*Our usage has been climbing steadily, which is great. A colleague told me the tier upgrades just keep happening automatically with no end point. Can I count on that?*

Your colleague is partly right. Organizations on the Claude API do advance through usage tiers automatically, based on usage thresholds. That automatic advancement has a ceiling, however: it goes only up to Tier 4, so don't plan on it continuing indefinitely. The tier matters because each one carries different spend limits and rate limits, with rate limits measured in requests, input tokens, and output tokens per minute. You can check which tier your organization is in now in the Claude Console.